**Removing the silence limit from a single Claude API stream (Python)**

A stream begins, then delivers nothing for 5 minutes: at that point the Anthropic Python SDK fails it by default. Changing the limit on the client has a side effect, since a client-level `timeout` also alters the limit for non-streaming requests. To lift the limit for the stream alone, override it on the streaming request:

```python
stream = client.with_options(timeout=None).messages.create(
    max_tokens=1024,
    messages=[{"role": "user", "content": "Hello, Claude"}],
    model="claude-opus-5-6",
    stream=True,
)
```

A number in place of `None` sets a different limit through the same `with_options(timeout=...)` call.